Which route should create the agent and environment for a new Claude Managed Agents project? The first choice is files synced by `ant apply`, with `ant` 2.18.0 or later. A missing or older CLI calls for an offer to install or upgrade it, not a silent switch. Should the user decline, or installation prove impossible, SDK code does the job once and saves the IDs, using the platform's own client on Claude Platform on AWS or Claude Models on Google Cloud (Anthropic managed). That code calls `environments.create()` first and `agents.create()` second.